A public health lecturer wants to ask an AI assistant about national survey figures on child health while preparing a class, instead of copying numbers out of reports by hand. The Demographic and Health Surveys listing on the Claude marketplace is built for this kind of question. It is an MCP that lets AI tools query the public aggregate-indicator API of The Demographic and Health Surveys (DHS) Program. "Aggregate" matters here: the API serves indicators summarized across respondents, and the MCP exposes no individual-level survey records. The listing sits at https://claude.com/marketplace/plugins/dhs-program and has an "Add to Claude" link. Once it is added, the lecturer's questions draw on data from the DHS Program, and the listing says that all results include a citation giving the survey, country, and year.